In a logistics dashboard built on the `anthropic` Python SDK, each request is tagged with the depot it came from. The client carries a general tag written as `X-Depot`, and a later entry for one call is written as `x-depot`. After upgrading to 1.x, the developer wants to know which value goes out.

The later one does. SDK 1.x compares header names without regard to case when it merges `default_headers`, `extra_headers`, `with_options(default_headers=...)` and `ANTHROPIC_CUSTOM_HEADERS`. A later entry replaces an earlier header of the same name, so the `x-depot` value takes the place of the `X-Depot` value.

Headers that the SDK sets itself follow the same rule. A later entry naming one of them replaces it, even when the capitalization is different from the SDK's own. Overriding a header therefore takes only the right name, in any casing.